`tool_use` content blocks, which carry Claude's tool calls in a Messages API conversation, need stable key ordering when prompt caching is in use. Prompt caching reuses a stored prefix only when the prompt segments are identical. Some languages, for example Swift and Go, randomize key order during JSON conversion, and that reordering breaks caches. Verifying the key order is a standard troubleshooting step.